Anthropic's research on software development impact, as cited in the Claude Code ROI guide in the anthropics/claude-code-monitoring-guide repository, found that 79% of Claude Code conversations were automation tasks, compared with 49% on Claude.ai. The guide also reports two interaction types from that research: 35.8% were feedback loop interactions, meaning iterative development and debugging, and 43.8% were directive conversations, meaning direct task completion.